Two freelancers building a booking tool for a language school disagree about the spelling of a Zoom web address. Tomás copied it from a sample workflow, and Aiko found it in a table of calls. They want to know which one to trust.

Within the Zoom plugin in Anthropic's knowledge-work-plugins repository, the table wins. The plugin's Users API reference, `skills/rest-api/references/users.md`, is meant for endpoint discovery and inventory, and its methods and paths are generated from the `paths` object of the official Zoom API Hub OpenAPI document. The same file says the plugin's `../examples/` folder is for orchestration patterns, meaning how several calls are combined into a working flow, and is not the canonical source of path names. Tomás can keep using the examples to learn the order of calls, while both of them take exact paths from the reference.